Colleagues keep messaging Daniel, a data analyst, to ask what his Claude Code plugin does, which release they have, and where the instructions are. He would like the plugin to answer those questions itself.

The fix lies in the metadata of `plugin.json`, the plugin's manifest. The plugin-structure skill's manifest reference, in Anthropic's plugin-dev plugin, recommends five practices, each with a reason. Always include a version, so that changes and updates can be tracked. Write a clear description, which helps users understand the plugin's purpose. Provide contact information so users can get support. Link to documentation, since that reduces the support burden. Choose a license that matches the project's goals.

For Daniel, this means filling in `version`, `description`, an `author` with an `email`, a `homepage` pointing to his documentation, and `license`.